A pilot has ended at Olumide's engineering consultancy, and he wants to take back a permission that Claude Desktop's local Microsoft 365 connector was given during it. He deletes the scope from the connector's `scope` field and considers the access gone.

That edit does only part of the job. Narrowing or removing `scope` shrinks what the connector requests at the next sign-in, but it does not narrow the tokens that the app registration can already obtain. Microsoft Entra issues tokens carrying every scope previously consented for the app, regardless of what is requested. To revoke the access, Olumide goes to **Enterprise applications** in the Microsoft Entra admin center, opens the connector's app, and removes the consent under **Permissions**.